**Why Claude didn't answer right after the click**

A wedding planner named Tomás uses a seating-chart tool that appears inside Claude. He clicks a button labeled "Ask Claude to balance the tables" and expects an immediate reply. The request instead shows up in his message box, unsent, and he wonders whether the tool is broken.

The tool is working as designed. It is an MCP App, an interactive UI from an MCP server that renders in Claude, and Claude acts on a message from an MCP App only with the user's agreement. Unless the user has already agreed to that app's messages, Claude does one of two things once it accepts the message: it asks the user to allow it, or it places the text in the message box, ready to send. Tomás gives his agreement by sending the text himself. Had Claude asked for permission, he would have agreed by allowing the message.